**I know project tag reports well. Anything to watch for as I extend my chat-and-session version with more groupings?**

Two things. First, grouping by `tags.claude_apps` in the Usage and Cost Analytics API has limits, and you should check them before you change the range or add another dimension such as `claude_project_id`. Second, the considerations for a report by project tag apply to reports with chat and session tags too, so what you already plan for carries over. Chat and session tags are the labels on chats, Claude Code sessions, and Cowork sessions outside claude.ai projects, and reports that include them are in beta for eligible Claude Enterprise organizations.